Two bodies of text stand behind any answer from a Claude model, and they are easy to mix up. One is the large corpus of data that the model was trained on. The other is whatever the model can refer to during generation, which includes the answer that it is producing. That second body serves as working memory for the model, and on the Claude API it is called the context window.